To check practice against what a privacy notice has promised, `/policy-monitor` in Anthropic's claude-for-legal privacy-legal plugin relies on the profile section named Privacy policy commitments. Verification, statutory timelines per regime, exemption application and the structure of template responses for data subject access requests sit under DSAR process. Section order, risk scoring, stakeholder framing and the question of when DPIA (data protection impact assessment) triggers apply to privacy impact assessment work are recorded under PIA house style.